**Can someone show a concrete category tree for cascading support ticket classification with Claude?**

In Anthropic's example for ticket routing on the Claude API, a top-level classifier sorts each ticket into one of three broad categories, and every category has a sub-classifier of its own:

* **Technical Issues:** Software Installation, Hardware Troubleshooting, Network Connectivity and others
* **Billing Questions:** Invoice Clarification, Payment Processing and Refund Requests
* **General Inquiries:** Product Information, Order Status, Partnership Opportunities and others

Take a customer who asks for their money back. The first classifier would place the ticket under Billing Questions. The billing sub-classifier would then choose among its three intents and label the ticket Refund Requests.